Three patent number prefixes signal that a patent needs a flag and routing instead of a claim chart during freedom-to-operate triage: `D` for design patents, `RE` for reissues and `PP` for plant patents. A `PP` patent falls outside the triage altogether and is sent to plant-patent counsel. The reason for the check is that the analysis is built for utility patents. Claude is given this prefix rule by the `fto-triage` skill, which ships in the ip-legal plugin of Anthropic's claude-for-legal repository.